A path-based rule in Claude Code can point somewhere other than you expect if you assume it is measured from the top of the git repository. For `.claude/settings.local.json`, that assumption is wrong even when the file itself is stored at the repository root. Both relative sandbox paths and permission rules beginning with `/` take a different starting point: the primary working directory of the session.